Finding where a memory file lives, opening it in an editor, reaching saved memories and toggling auto memory all happen in one place in Claude Code. The file locations shown there cover both the user scope and the project scope, which helps when you suspect a file loaded from somewhere you didn't expect. The command that provides all of this is `/memory`.